**Guiding Claude's responses with sample pairs**

A developer who wants to steer how Claude responds can place sample inputs in the prompt, each matched with the output it should produce. For a task that labels tweets, the prompt might pair a sarcastic complaint about a flight delay with the label "Negative". Supplying input/output pairs as guidance ranks among the most effective techniques in prompt engineering, and it goes by the names "one-shot" prompting and "multi-shot" prompting.